**An edit that spares Claude Opus 5 blocks but can break Claude Fable 5.1 blocks**

Picture a six-turn Claude API conversation: Claude Opus 5 answered turns one to three, then Claude Fable 5.1 took over. The client now rewrites the first user message and sends the history to Claude Fable 5.1. The `thinking` blocks from turns one to three survive, since blocks from an older model give Claude Fable 5.1 no conversation record to compare against. The blocks from turn four onward are the ones at risk. They are subject to the prefix check, the test that the conversation before a block has not changed.